**Q: About to push my copy of the claude-agent-sdk-demos email-agent to Git. Anything from the Accounting Email Listener I should keep out?**

Yes. `credentials.json` (the downloaded OAuth client credentials) and `token.pickle` (the saved Gmail authentication token) both contain sensitive data and must never be committed to version control. Add them to `.gitignore` before you push, along with `processed_emails.json`, the file that tracks processed email IDs:

```bash
echo "credentials.json" >> .gitignore
echo "token.pickle" >> .gitignore
echo "processed_emails.json" >> .gitignore
```